Before recommending any developer tool, Olumide, an independent consultant who advises software teams, asks one question: does the vendor use it on its own work? A client is considering automated reviews of its pull requests from Anthropic, and Olumide wants that answer for his report.

For Code Review, the Claude Code feature that checks pull requests for bugs, the answer is yes. In its October 15, 2026 announcement of general availability, Anthropic wrote, "We also run Code Review on pull requests at Anthropic, which shows us where reviews slow our own engineers down." Anthropic presents this internal use as one input to the changes it shipped, and feedback from teams in the research preview as the other. Olumide can report that Anthropic runs the tool on its own pull requests, noting that this is Anthropic's own account.